Anthropic's article "Zero Trust for AI agents," dated May 27, 2026, stated that frontier AI models are compressing the timeline between vulnerability and exploit from months to hours. The article said the speed gain reaches both sides. Defenders who adopt these tools find and fix bugs faster. Attackers move faster too, whether they adopt the tools themselves or simply wait for defenders' patches and reverse-engineer those patches into exploits.